What a worker puts in `expected_last_heartbeat` depends on whether it is claiming a lease or continuing one. The parameter belongs to Record Heartbeat (`POST /v1/environments/{environment_id}/work/{work_id}/heartbeat`), the beta Claude API endpoint for work items in self-hosted sandbox environments. For the second heartbeat and all later ones, the worker copies the server's previous `last_heartbeat` value without altering it. For the very first heartbeat, which claims a lease that is still unclaimed, the worker sends the literal string `NO_HEARTBEAT`.